The Readwise plugin's listing in the Claude marketplace makes three claims about the tools that the plugin exposes. It says that users can "trivially triage" their library, that they can organize it, and that they can "give Claude access to every word of everything you've read". The library in question is the user's collection of Readwise highlights and Reader documents.